`/keybindings` is the Claude Code command for remapping keys, and any key can be remapped. The settings live-reload, so a change takes effect as you make it. Claude Code stores them in `~/.claude/keybindings.json`. Vim keybindings are found elsewhere, under `/config` → Editor mode.